Priya maintains a Django billing service and works in a terminal all day. Whenever Claude starts a long answer in Claude Code, her screen blinks, and when she tries to reread earlier output, the scroll position jumps away from the line she was on. She has taken to waiting until Claude finishes before looking at anything.

Claude Code has a fullscreen rendering mode for this symptom: a display that flickers, or a scroll position that jumps, while Claude is working. Priya can switch by typing this at the prompt:

```
/tui fullscreen
```

One habit changes afterward. In fullscreen mode she scrolls inside Claude Code itself, with the mouse or PageUp, and no longer uses her terminal's native scrollback. The switch isn't available in screen reader mode, where Claude Code renders plain scrolling text except in attached background sessions.